When Claude Code's built-in safety check ends on February 16, 2027, some organizations running Claude Desktop on 3P may still need a model for which their provider doesn't review actions. In that case Auto mode should be taken away. It disappears from both the Claude tab and the Code tab after each user has quit Claude Desktop and opened it again. The administrator does this by turning off **Allow Auto mode**, whose key is `autoModeEnabled`.